A principal investigator is reviewing a technician's results before they go into a manuscript. The cell types were assigned automatically from an atlas, and she asks how anyone has checked that the labels deserve trust.

Two quality control checks for scANVI predictions are given in the scvi-tools label transfer guide, which ships in Anthropic's bio-research plugin. scANVI is the model that transfers labels from annotated reference data to unannotated query data.

The first check is confidence filtering. scANVI transfers labels probabilistically, so each cell has a prediction score, and cells are split into high and low confidence groups at a threshold, which is 0.7 in the example.

The second is marker validation. For each predicted cell type, the mean expression of known marker genes is printed, such as CD3D and CD3E among cells predicted as T cells. The technician can run both on the annotated query data.